**No safety net against skipped objects**

Imagine one sandbox template is overlooked while a GKE cluster running self-hosted Claude Managed Agents leaves the Agent Sandbox `v1alpha1` API. After GKE drops `v1alpha1`, nobody can read that template or delete it. The protection is sequence, and the operator alone has to enforce it, because Kubernetes performs no check. First write every object back as `v1beta1` with an empty merge patch:

```bash
kubectl -n "$namespace" patch "$type" "$name" --type=merge -p '{}'
```

Only when all objects across the cluster are done should the custom resource definitions' `storedVersions` status be set to `["v1beta1"]`.